So that a filter-defined list of accounts or champions stays current and future runs have a starting point, it can be stored as a segment in Common Room. The seller has to approve this first, so it is presented as an offer. An existing saved watchlist segment, if there is one, gets reused. The save is done with `commonroom_create_segment`, as instructed in the `watchlist` skill of the partner-built Common Room plugin in anthropics/knowledge-work-plugins.